A crop-monitoring agent on Opus 5.5 fetches satellite tiles with a tool. The tool returns the word "done", and the app then posts the tile as a separate ordinary user message. By midseason the conversation is full of outdated tiles with no clean way to remove them.

The Claude API has no server-side way to prune an image that sits in a plain user turn. Removing it on the client is an edit under preserved thinking, the check that binds each `thinking` block to the messages before it, and the later reasoning is lost or the request fails.

Old tool results are different: server-side context editing can clear them without a client edit. The agent should therefore return each tile inside the `tool_result` of the tool that fetched it. The same placement suits images that a tool generates.